A morning meeting that hears its dashboard was "updated" will trust it, even if nobody rebuilt the page. To prevent that, Claude is instructed to use the word only after the current run's publish has returned a URL. Three other words, "shared," "scheduled" and "posted," are ruled out entirely; the page is private until its user chooses to share it, and the overnight run does no sharing. These wording rules come from `morning-plant-pulse`, the overnight reporting skill in Anthropic's Claude for Manufacturing plugin.